An open-source changelog generator lets each user choose where to reach Claude, and its maintainer can't predict the choice. She wants request timing to work for everyone and has been sketching a separate timing wrapper for each cloud.

Building on the Messages API removes the need for that. It is the one API for which OpenTelemetry tracing in the Anthropic SDK is listed as available on every supported platform: the Claude API, Claude Platform on AWS, Amazon Bedrock, Amazon Bedrock (bedrock-runtime), Claude Models on Google Cloud (Anthropic managed), Claude Models on Google Cloud (Google managed), and Microsoft Foundry. All models are covered.

The SDK emits a span, a record of one operation, for each request, and the application's exporter sends it on. The tracer provider must be registered before the first call. Managed Agents is listed only for the Claude API, Claude Platform on AWS, and the Anthropic managed Google Cloud offering.